**Q: Our team already has a slide template we use for everything. Am I stuck with whatever look Plus AI MCP picks?**

No, you can bring your own. Plus AI MCP, the plugin that lets Claude create and edit PowerPoint presentations through Plus AI, accepts uploads of custom PowerPoint templates and design references. It can also work from example slides. Templates apply to later revisions too, since the plugin can apply updates to presentations using your templates. One sample request on its Claude marketplace listing shows the pattern: "Use my PowerPoint template to create a presentation on the history of ChatGPT." Building or updating a deck this way needs eligible Plus AI account access and spends Plus AI credits.